A marketplace `url` source's `headersHelper` is a command that Claude Code runs to get HTTP headers for that marketplace's requests. It is declared in a settings file, for example in an `extraKnownMarketplaces` entry, and not in the catalog that the marketplace publishes. For that reason Claude Code doesn't ask the user to accept it on each install or update. The settings file holding the declaration determines when the command runs.